The FDA protocol template in Anthropic's clinical-trial-protocol skill gives example confidentiality text on data storage, to be customized. Participants' contact information is stored securely at each clinical site. Research data transmitted to the Data Coordinating Center, whose name authors fill in, leaves out contact and identifying information, and participants are identified by a unique study identification number. Data entry and study management systems are secured and password protected. At the end of the study, databases are de-identified and archived, and records stay in a secure location as long as the reviewing Institutional Review Board (IRB), institutional policies or sponsor requirements dictate.